The Read tool's PDF page results changed in version 0.3.335 of the Claude Agent SDK for TypeScript. An app now has two places to get the page images: the `tool_result`, or a `PostToolUse` hook that the call waits for. Reading them from `file.outputDir` afterwards is no longer the way to get them.